**Q: I'd like my backup model in server-side fallback to skip fast mode and run at normal prices. Possible per model?**

Yes, per entry. Server-side fallback is a Claude API beta (header `server-side-fallback-2026-07-01`) that retries a refused request on another model, and any attempt that runs in fast mode is charged under fast mode pricing. To opt one fallback model out, set `speed` to `null` on its entry in `fallbacks`:

```json
"speed": null
```

That attempt then runs at standard speed and is billed at standard prices for its model. The setting belongs to the entry you put it on, so add it to each fallback entry that you want at standard speed.